An editor at a newsroom adds a few lines of guidance for Claude to her desk's Slack channel. She worries that doing so wipes out the guidance written at a broader level for the whole organization.

It does not. The `instructions` setting of a Claude Tag Slack channel adds up across settings levels: the text of every level that sets it is joined, broadest first. This differs from `enabled`, `environment_id`, `guest_policy` and `model`, where the nearest level that sets a value decides.

The `anthropic_beta_claude_tag_slack_channels` data source in the Anthropic Terraform provider shows the outcome:

```hcl
data "anthropic_beta_claude_tag_slack_channels" "desk" {
  slack_workspace_id = "T0123ABCD"
  slack_channel_id   = "C0456EFGH"
  include_inherited  = true
}
```

With `include_inherited = true`, `settings` holds what applies in the channel. `sources.instructions` lists every level that contributes text, broadest first, in the order their text is joined.